A ski-rental shop takes gear requests through a chat box and needs each one reduced to a customer name and an item. The developer knows the shape she wants but not where in the request it belongs, or where the answer will show up.

The Claude API feature is JSON outputs, and its request field is `output_config.format`. That object carries `type: "json_schema"` and a `schema`:

```json
"output_config": {
  "format": {
    "type": "json_schema",
    "schema": {
      "type": "object",
      "properties": {
        "customer": {"type": "string"},
        "item": {"type": "string"}
      },
      "required": ["customer", "item"],
      "additionalProperties": false
    }
  }
}
```

With a supported model such as `claude-opus-5-6`, the JSON arrives in the response's text content block, so her code reads it from there. If she uses an SDK helper instead, such as the Python SDK's `client.messages.parse()`, the helper fills in the field and parses the response into her own type.